**Q: pptxgenjs deck has a "Default-N" section I never made. Why?**

Some slide ended up without a section. The pptx skill in Anthropic's anthropics/skills repository names two causes. The first is a slide added with no `sectionTitle`. The second arises when all sections are declared up front: a table that auto-pages, meaning it spills onto continuation slides, puts those extra slides in a stray "Default-N" section. The skill's pattern is to call `pres.addSection({ title })` just before the first slide of that section, rather than declaring them all at the start, and then to pass `sectionTitle` on every `addSlide` call:

```js
pres.addSection({ title })
addSlide({ masterName, sectionTitle })
```